**Would a cleaned-up text summary of each conversation do for hill-climbing traces? I'd rather not store everything.**

It wouldn't. The `/claude-api hillclimb` layout expects each file `traces/<id>_rep<k>.json` to contain the verbatim conversation as a JSON list of turns. Every turn has `role` and `content`, and may add `thinking` and `name`. Five roles are valid: `system`, `user`, `assistant`, `tool_call` and `tool_result`. In the filename, `<id>` is the case id and `<k>` is the rep number, so the first run of `case_17` is saved as `case_17_rep0.json`.

```json
[ {"role": "system", "content": "You answer billing questions."},
  {"role": "user", "content": "When is my invoice due?"},
  {"role": "assistant", "content": "Invoices are due on the 1st.", "thinking": "..."} ]
```